A security control, in the Security posture activities of the Compliance API Activity Feed, is one recommended setting or practice. An attestation is a person's recorded statement about such a control. Three fields of an `org_security_control_attestation_updated` activity express these ideas:

```json
"control": "directory_sync_enabled",
"action": "attested",
"status": "accepted_risk"
```

`control` names the security control, `action` says what happened to its attestation, and `status` is the attestation's value.